**Streaming runner in Go, compaction scheduled. I only get events, so where's the compaction message? And can I touch `Params` while it streams?**

On the Anthropic Go SDK's streaming tool runner, created with `NewToolRunnerStreaming()`, call `runner.LastMessage()` after you've consumed the turn's events. That gives you the compaction response, the summary message requested through `CompactBeforeNextTurn()` under the `compact-2026-09-04` beta.

As for `Params`, leave `Params.Messages` alone while the compaction response is streaming, since that response is about to replace those messages. Replacing the slice or appending to it ends the stream with an error, although your messages are kept. Other params can still be modified in that window, subject to the usual rule that `System` and `Tools` are fixed during a run unless `DisableThread` is set.